Inside a music-production assistant, lyric requests go to one Claude model with a songwriting prompt, and mixing questions go to another with its own tools, all in a single chat. Sessions are already live, and the team is tightening how history is sent.

With preserved thinking on the Claude API, each model should keep receiving the last version of its own `system` and `tools`. A gap remains. When a model is able to read `thinking` blocks that the other produced, it goes on to run the prefix check, which asks whether the conversation before the block is unchanged. The per-model setup still fails there.

On that model's requests, set `prefix_mismatch_behavior` to `"drop_block"`. This value needs `adaptive` thinking. Without it, the alternative is one shared `system` and `tools` for all models, with earlier thinking deleted once.